`skill.md` in the Sentry triage Managed Agents quickstart (`managed-agents/sentry` in anthropics/claude-quickstarts) contains a setup checklist, a debugging table and a set of gotchas. There are six gotchas: the vault always sends `Authorization: Bearer`; `allow_mcp_servers` versus `allowed_hosts`; archive-to-reauthorize; a deployment pins an agent version; DST cron semantics; and auto-pause. The quickstart's CLAUDE.md points Claude to this file during setup and debugging.